A Friday cron job at a music-licensing company hunts for newly added plugins in the company's "catalog-tools" collection and sets access on each one individually. Claude Enterprise's Plugins API can replace it with one call that gives the organization-owned marketplace (the collection) a default installation setting. In Python, with an Enterprise Admin API key that has `write:plugins`:

```python
import anthropic

client = anthropic.Anthropic()

marketplace = client.organization.plugin_marketplaces.update(
    "marketplace_01Lp8uM5qS1yG6tV3aW4kQ7r",
    default_installation_preference="available",
)
```

This is `POST /v1/organizations/plugin_marketplaces/{marketplace_id}`. The field `default_installation_preference` is required, and no other field can be updated there. Every plugin in the marketplace that lacks an organization-wide setting of its own then reports the default as its `organization_installation_preference`, and plugins added later do too. Plugins that the cron job already gave their own organization-wide setting keep it; removing that setting makes a plugin inherit the default again.